`coordinated_projects_enabled` is the `type` of a settings update that the Claude Compliance API reports through `GET /v1/compliance/activities`, in the `updates` array of a `ClaudeOrganizationSettingsUpdated` activity. It marks a change to the organization's "Project coordinator" setting. This setting governs whether members may work in projects that Claude coordinates, meaning projects whose `is_coordinated` is true. The optional `current_value` and `previous_value` fields on the entry hold a boolean or null.